**Some of my Claude API requests include `billing_policy` and most don't. Which of them have to opt in to the beta?**

**Answer:** Just the ones that send `billing_policy`. Linked billing, the feature that bills Claude API requests to a customer's own Claude organization, is in beta, and its beta header is:

```
user-profiles-billing-2026-10-01
```

The presence of `billing_policy` is the trigger. A request that includes it needs the header, and a request that omits it doesn't need this header at all. A tidy way to organize your code is to attach the header in the same place that adds `billing_policy`, so the two travel together. Since the feature is prerelease, its endpoints, parameters and behavior can change during the beta.